A refresh in Sign in with Claude, which is a beta service, supplies your app with a new ID token, and the user is not sent back to Claude for it. It uses a refresh token, which an app obtains by turning on **Offline access** on its **Permissions** tab and requesting the `offline_access` scope when the user signs in.